**Comparison: three skills in the Automations.app paid media plugin**

PPC & Paid Media Skills - Automations.app appears in the Claude marketplace under the Marketing and APIs categories. It carries the Verified developer tier, which indicates that Anthropic has verified the identity of its developer, Automations.app. PPC stands for pay-per-click advertising. The table compares three of the plugin's skills as its listing describes them.

| Skill | Action | What it works on | Stated qualities or limits |
|---|---|---|---|
| `ppc-ad-creative-brief` | Drafts | A differentiated ad creative matrix for paid search or social | Verifiable claims and a testable message |
| `ppc-audience-segmentation` | Plans | Prospecting, retargeting, exclusions, and audience tests | Compliant, and done without uploading lists |
| `ppc-agency-handoff` | Prepares | An agency or in-house PPC handoff | Permission, ownership, quality controls and decision history |

Each skill has a different subject. The creative brief skill concerns what an ad says, and the matrix it drafts may be for paid search or for social. The audience skill concerns who is reached and who is excluded. The handoff skill concerns passing PPC work on, in both agency and in-house settings.

The descriptions also differ in the kind of condition they state. For `ppc-ad-creative-brief` and `ppc-agency-handoff`, the listing says what the result includes: claims that can be verified and a message that can be tested in the first case, and permission, ownership, quality controls and decision history in the second. For `ppc-audience-segmentation`, it also names something the skill does not do, which is upload lists.